12/4/2026 can be read as 4 December or as 12 April. Anthropic's Claude for Manufacturing plugin picks whichever reading is later, provided it does not fall after tomorrow. Some closed records have a date that cannot be read at all. The machine is then listed for lockout if it is down or has stopped producing while other machines keep running, and in any other case its name goes into `cannot_tell`. Both rules are part of how `pulse_compute.py` builds the lockout list for the morning-plant-pulse skill.